**`--manifest` and `--image` of `install-agent-sandbox.sh`**

`--manifest` and `--image` let the script install the Agent Sandbox controller for self-hosted Claude Managed Agents sandboxes where GitHub or `registry.k8s.io` is out of reach. Download the manifest elsewhere and copy the image to your registry. `IMAGE` is the image as `--help` prints it, and `COPY` is its name in your registry:

```sh
docker buildx imagetools create --tag COPY IMAGE
sh sandboxes/kubernetes/install-agent-sandbox.sh --context CONTEXT --manifest sandbox-with-extensions.yaml --image COPY
```

A copy with another digest leaves the controller in `ImagePullBackOff`. Pass the same `--image` on every later run, or the controller moves back to `registry.k8s.io`.